Review cases, summaries and notices reach a customer-held Amazon S3 bucket through a single IAM role in Enterprise Frontier Safeguards (EFS) on Claude Platform. Anthropic writes them to `review-cases/`, `review-summaries/` and `review-notices/`, and can read and list the cases again. The same role picks up the customer's responses by reading and listing `review-responses/`. Two things are beyond it: reading a transcript, and writing, changing or deleting a response. The CloudFormation template calls it the review role and names it `anthropic-efs-${RoleDigest}-review`, filling in `${RoleDigest}` itself.